A tour guide who plans small group trips abroad already uses Claude to draft itineraries. She wants her clients to have something to do in the evenings, such as a concert or a show, and she would like to look for those outings inside Claude.

Fever Event Discovery fits her need. It is a listing in the Claude marketplace, and its purpose is to discover and explore live entertainment experiences worldwide through Fever. Because the coverage is described as worldwide, it suits someone whose trips go to different countries.

To get it, she opens the listing at https://claude.com/marketplace/plugins/fever-event-discovery and chooses "Add to Claude", a link that opens in a new tab. The listing sums up the plugin in one line: "Discover live entertainment events worldwide".